`claude.ai didn't say whether` and `Claude Code can't tell if` are fragments of two messages that end `claude mcp add --web`, the Claude Code command for adding a remote MCP server to your claude.ai account as a connector. Both have the same remedy. Visit claude.ai/customize/connectors and check that the connector is connected, then run this in an open Claude Code session:

```
/reload-plugins
```

That command also reloads connectors.